After retiring static API keys from its e-commerce backend, a small team wants to add two things to the same build machine: Claude Code for automated refactoring and a returns-handling agent written with the Claude Agent SDK. They assume each tool needs its own key again.

Neither does. The backend uses a Workload Identity Federation (WIF) profile, a named configuration file describing how to exchange an identity provider's JWT for a short-lived Anthropic token. Claude Code and the Claude Agent SDK resolve the active profile in the same order as the Claude SDK and the `ant` CLI: `$ANTHROPIC_PROFILE`, then the contents of `<config_dir>/active_config`, then the name `default`.

The existing federation profile therefore authenticates both tools with no additional setup. To pin the machine to the profile stored at `configs/production.json`, the team sets:

```bash
export ANTHROPIC_PROFILE=production
```